**Compression, redirects and cookies in front of a verdict server**

If a proxy compresses responses or redirects traffic for your AI security server, it conflicts with Inference hooks (Claude Enterprise only), where Anthropic calls that server for allow or deny decisions. Anthropic needs an uncompressed answer, will not follow a redirect, and disregards any cookie you set. Extra JSON keys are harmless, as with the server-defined `rule` key here:

```json
{
  "action": "allow",
  "rule": "default"
}
```

Size is bounded, though: only up to 64 KiB is read from the verdict response body.